Project visibility and sharing are Claude features for users on Team or Enterprise plans. They determine who in an organization can view and use a project. Using them as described depends on public projects and project sharing being enabled for the organization, and admins can turn off either one. The features cover classic projects only. The new version of projects, which is in beta, is private to the user who creates it and can't be shared.